capturing-what-settles is one of the skills in the Dazzer plugin on the Claude plugin marketplace. It states when work is captured into the Dazzer memory, which a person and their team's AI tools read from and save to. Capture happens at each boundary where a decision, fact or correction settles, or where a task finishes. The skill covers confirming what is already recorded and saving what is new.